The `page` query parameter takes the opaque `next_page` token from the previous response when listing projects or project attachments in Anthropic's Compliance API (Claude Enterprise only). Chats and the Activity Feed use `first_id`/`last_id` cursors instead. A page can hold fewer entries than `limit`, or none, while `has_more` is `true`, so stop only once `has_more` is `false`. Here `$NEXT_PAGE` holds the token:

```bash
curl --fail-with-body -sS -G \
  "https://api.anthropic.com/v1/compliance/apps/projects/claude_proj_01KGp4eZNug9ri4kE35RSppq/attachments" \
  --data-urlencode "page=$NEXT_PAGE" \
  -H "x-api-key: $ANTHROPIC_COMPLIANCE_ACCESS_KEY" \
  -H "anthropic-version: 2026-10-21"
```